An infrastructure engineer at a freight-rate calculator was tidying up encryption keys on Tuesday. Since then, the developers of its chat assistant can't open flagged messages, and they suspect a connection. Their workspace has a customer-managed key.

That key can block message reads, the Safety Cases API requests that read a flagged message, and two symptoms point toward it.

The first is a 400 error whose `error.details.error_code` is `cmek_key_disabled`. It states that the customer-managed key refused the read. Fix the cause and try again, then contact the Anthropic account team if the error continues.

The second is a message read that keeps returning a 503 error. In a workspace with a customer-managed key, check that key using the CMEK troubleshooting guidance. If the message still can't be read, investigate it another way, through its Transcript or your own logs.